Twenty shares per page is the default when a Claude Enterprise organization lists a Plugin's shares through the Claude Plugins API, and a caller can choose any page size from 1 to 100. To read further, the caller copies the response's token, such as `"next_page": "page_MjAyNi0wOS0xNlQxNDowNTowOVo"`, into the following request. That field holds a string or null. On List Plugin Shares (`GET /v1/organizations/plugins/{plugin_id}/shares`), the size goes in the `limit` query parameter and the token goes in `page`, whose maximum length is 2048.